The `url` source for `allowedPluginMarketplaces` (beta) was added to third-party (3P) deployments in Claude Desktop v1.32352.0 (2026-08-17). It referred to a hosted `marketplace.json` that delivered plugins as zip archives over HTTPS, with no git on the device. Setting `manifestSha256` pinned the exact manifest, and that key was required for automatically installed plugins.